**SSH executable lookup on Windows in Code (Claude Desktop v2.37337.1)**

SSH in the Code part of Claude Desktop on Windows was narrowed in v2.37337.1, released 2026-10-13, to use only an `ssh.exe` found on `PATH`. Scripts that shared the name stopped counting: a wrapper called `ssh` with a `.bat`, `.cmd`, or `.ps1` extension was no longer run. The change was listed for Windows alone.